**Why Claude Code refuses an eval case name**

An eval case called `con`, or one with a trailing `.`, gets rejected even when you aren't on Windows, because names Windows can't store are disallowed on all platforms. A name also fails if it opens with `_`, `-`, or `.`, or if it includes any character other than letters, digits, and those three symbols. These limits apply to the case name given to `claude plugin eval init`, the suite-creation command in v2.1.269 and later.